Three replenishment orders should have gone out overnight at a furniture retailer, yet at 8 AM the agent's session was still parked on its first order-placing call. The job is a scheduled deployment in Claude Managed Agents (beta header `managed-agents-2026-04-01`), which creates a session on a cron schedule. No client is attached when such a run fires, so a tool call that pauses for approval has nobody to answer it, and the run waits indefinitely.

The remedy is a webhook handler for `session.status_idled` that answers the paused call. There is one catch. If the deployment was created with `async_tools` set to `{"type": "enabled"}`, that webhook might not fire for such a call. The retailer's backend then also needs to list the events of sessions that are `running`, so it finds the waiting calls the webhook did not report.